After a successful pilot with one AI model, a startup's technical co-founder faces a question from his board: should the company standardize on that model for everything? Newfront, an insurance platform, offers one example of how a company handled that step. According to Anthropic's case study, Claude correctly answered twelve of the twenty tough benefits questions that Newfront used as a test, and that initial success convinced Newfront to expand Claude's role across its platform. Newfront did not commit to a single model for all work. It maintains a flexible approach, choosing the right AI for each specific challenge, and uses Claude for its most complex natural language needs.